**Q: Prereqs for Claude Managed Agents sandboxes on Kubernetes?**

The cluster needs three things:

- nodes that can run gVisor, because each session runs as one gVisor pod
- the Agent Sandbox controller (`kubernetes-sigs/agent-sandbox`), which manages the sandbox pods
- a CNI (the cluster's network plugin) that enforces NetworkPolicy

The machine that you install from needs two tools: `kubectl` 1.27 or newer, and `helm` 3 or newer for the `cma-sandboxes` chart.

How you meet the cluster requirements depends on the platform. GKE offers the controller as the Agent Sandbox add-on. On EKS and any other cluster, you install the upstream controller before the chart.